The position of `session.usage` is guaranteed during a budget pause in Claude Managed Agents. It always comes directly before the `session.status_idle` event whose `stop_reason` is `budget_reached`, with nothing in between. Its content is a snapshot of the session's cumulative usage and its tracked list cost, including token totals and a `list_cost` of the form `{amount, currency}`. The event appears on the session stream and in the events list, but not on child threads' own streams.